**I have Python 3.12 on my laptop and my phone plugged in. That should be enough for Android-MCP, shouldn't it?**

No, that setup falls short. Android-MCP, the MCP server that connects AI agents to Android devices, has three minimum requirements in its Claude marketplace listing: Python 3.13 or higher, Android Debug Bridge (ADB), and the UV package manager. Python 3.12 is below the minimum version, so it needs upgrading. Plugging in the phone covers only part of the device condition, because ADB must be installed and the device must be both connected and authorized. UV, which the listing describes as a fast Python package manager, has to be installed as well.